**Five common beliefs about Claude API prompt caching, checked**

Prompt caching stores the rendered start of a prompt, up to a `cache_control` marker called a breakpoint, so that later requests can read it at a reduced price. Several assumptions about it turn out to be wrong.

*"Only the system prompt can be cached."* System text blocks accept the marker, but so do tool definitions and message blocks of type `text`, `image`, `tool_use`, `tool_result` and `document`.

*"If the marker did nothing, I would get an error."* A prefix below the model's minimum cacheable length is skipped silently. The request succeeds and reports `cache_creation_input_tokens: 0`.

*"Each generation lowers the minimum."* Claude Opus 4 needs 1024 tokens, while the later Opus 4.5 and Opus 4.6 need 4096, as does Haiku 4.5. Those three have the highest threshold of any model. A 3K-token prompt caches on Claude Opus 5, Opus 4.8 and Sonnet 4.6, but not on Opus 4.6 or Haiku 4.5.

*"A cache read always costs a tenth of normal input."* About 0.1× base input is the rate on many models, not all. Claude Fable 5.2 and Claude Mythos 5.2 read at 0.025× ($0.20/MTok), as do Claude Fable 5.1 and Claude Mythos 5.1 ($0.25/MTok). The multiplier is 0.05× for Claude Opus 5.6 and Claude Opus 5.5 ($0.20/MTok) and for Claude Sonnet 5.6 and Claude Sonnet 5.5 ($0.10/MTok).

*"An identical prompt hits the cache wherever it is sent from."* No entry is ever shared between organizations. On Amazon Bedrock and Google Cloud the organization is the boundary. On the Claude API, Claude Platform on AWS and Microsoft Foundry the boundary is tighter, because each workspace has its own cache.